**We run several instances of our Python agent against one bucket, and a loaded transcript occasionally comes back with entries out of order. We're on the Claude Agent SDK's S3 example session store. What would cause that?**

Check the clocks on your writers. The S3 reference adapter in the Claude Agent SDK for Python writes a new JSONL part file on each `append()`, and it orders those parts by the client-side wall clock. When multiple writer instances have clock skew greater than 1 second, `load()` may return results out of order.

There are two remedies: keep the instances synchronized with NTP, or arrange for each session to have a single writer.